The Verification Portal is Anthropic's site for applying to programs. Companies on Claude Platform, Claude Platform on AWS, or Claude Models on Google Cloud (Anthropic managed) use it to apply for Enterprise Frontier Safeguards (EFS), which is in beta. EFS is meant for established organizations that Anthropic can verify from public records. An application can spend several weeks in review.